Every cold email should carry a way to unsubscribe, and opt-outs should be honored: that guidance appears on the Claude marketplace page of a B2B prospecting plugin. The page also says users can see estimated credits before they import and can follow replies once a campaign has gone out. The plugin making these statements is Enginy.